**Q: Admin here. Which setting names and tool names matter for Claude Code cross-session messaging?**

The related settings are `crossSessionInbound`, `isolatePeerMachines` and `dialogExpiry`. The tools are `ListAgents`, which Claude uses to discover a target session, and `SendMessage`, which sends it text. Users never call either tool themselves.

Setting `crossSessionInbound` to `refuse` discards incoming messages. Setting `isolatePeerMachines` to `true` requires approval before a message leaves for a session beyond the machine, even in `bypassPermissions` mode. In managed settings, you can remove both tools and refuse messages for an organization:

```json
{
  "permissions": {
    "deny": ["SendMessage", "ListAgents"]
  },
  "crossSessionInbound": "refuse"
}
```

Denying `SendMessage` also removes messaging to subagents and agent-team teammates, since the same tool serves both.